A vendor's draft lets it keep anonymized data derived from the customer's account, and the in-house counsel at a publishing company realizes her team never decided whether it accepts that.

When the team's commercial-legal CLAUDE.md doesn't address a SaaS-specific term that comes up in a review, the saas-msa-review skill in Anthropic's claude-for-legal repository tells Claude to ask:

> Your playbook doesn't cover [term — e.g., "maximum acceptable auto-renewal notice window" or "whether vendor retention of anonymized derivatives is acceptable"]. What's your team's position? I'll add it to `~/.claude/plugins/config/claude-for-legal/commercial-legal/CLAUDE.md`.

Claude then records the answer in that file and proceeds with the review. The skill ships without defaults for SaaS positions, so the position on this term comes from her team.